The code `remote_sessions_not_enabled`, sent with status `403`, points to an organization-level condition in the Claude Tag API (beta, Claude Enterprise only): the Claude organization is not enabled to run Claude's sessions in the cloud. The error can appear on a request that adds to a Bundle, for instance one that puts a new plugin or repository in its list. Requests that only remove are allowed for that organization.